Suppose a Claude Messages API request sets `{ "type": "ephemeral", "ttl": "1h" }` as its top-level `cache_control`, while its final content block has an explicit `cache_control` with a 5-minute lifetime. The mismatch produces a 400 error. Had both used an identical TTL, the top-level setting would simply have had no effect. This is how automatic prompt caching treats a last block that is already an explicit breakpoint.